An engineering lead wants small fixes raised in chat to become code changes, and he has to decide which rooms to use and which tools to hook up.

The Claude Tag guide for startups (November 13, 2026) gives an example setup for its "Thread to PR" use case, in which Claude, added to a Slack channel, turns a thread into a draft pull request (PR).

- **Channels:** #quick-wins, #bug-bash, #product-feedback, #feature-requests, #ux-papercuts, #tech-debt, #design-polish
- **Connectors:** GitHub, GitLab, Linear, Jira, Confluence, Notion, Figma, Sentry
- **Threads and routines:** one request per thread, weekly backlog sweep, daily PR roundup, weekly shipped recap

The lead could add Claude to #bug-bash and #feature-requests, connect GitHub and Linear, and ask teammates to keep each request in its own thread. Two of the routines run weekly, the backlog sweep and the shipped recap, while the PR roundup runs daily.